**Q: A colleague says that touching `speed` at all in our custom refusal retry voids the credit token. True?**

A: Half true, since the direction of the change matters. When your own code resends a refused Claude API request to a fallback model, deleting `speed` leaves a credit token valid. Adding `speed` is the change that invalidates it.

So a refused fast mode request can be retried at standard speed by removing the field, and the token still holds. A request that had no `speed` can't gain one in the retry without losing the token. If the original had `speed` and you want to keep it, do so only when you have fast mode on the fallback model, and send any beta that fast mode needs there.